**I'm new to evals. What am I supposed to learn from the very first run in a Claude model × effort cost search?**

The first run tells you which kind of workload you have. The search walks a grid of cells, each pairing a model tier with an effort level. It starts at the entry cell, the highest cost-plausible new-generation tier at low effort, and checks the score against a quality floor fixed beforehand. In two measured migrations, that cell passed on the ordinary-workload eval and failed on the frontier-hard eval. The regime decides whether upgrading the model works as a cost lever or as a quality lever, and finding out costs one bounded probe. Measure it on your own eval, since those two results only show the possible shapes.